Converting an existing slow tool to async tools on the Messages API (Claude Opus 4.8 and newer) leaves its definition untouched. The changes are elsewhere: the request declares the wait tool, and the application first answers the call with `status: "running"`. A test runner that takes minutes therefore stays an ordinary custom tool with `name`, `description` and `input_schema`, and no field marks it as async:

```json
{
  "name": "run_tests",
  "description": "Run the test suite of one package. A run takes minutes.",
  "input_schema": {
    "type": "object",
    "properties": { "package": { "type": "string" } },
    "required": ["package"]
  }
}
```

Only custom tools defined in the request qualify. Calls to server tools, MCP connector tools, or Anthropic-schema client tools such as bash can't be async.